`com.anthropic.client` and `com.anthropic.client.okhttp` are the two packages a Java file imports from to create a Claude API client. The first supplies `AnthropicClient`, used as the variable's type. The second supplies `AnthropicOkHttpClient`, the class whose `fromEnv()` or `builder()` method produces the client. The Anthropic Java SDK needs both imports for the declaration below.

```java
import com.anthropic.client.AnthropicClient;
import com.anthropic.client.okhttp.AnthropicOkHttpClient;

AnthropicClient client = AnthropicOkHttpClient.fromEnv();
```